**After enabling web search, my usage shows extra cache creation tokens**

*Nothing else changed in my Claude Messages API code. I added the web search tool, and now `ephemeral_5m_input_tokens` is above zero without my requesting a 5-minute cache. Did I misconfigure something?*

Most likely not. Web search is a server tool, and server tool results are cached automatically. Using such tools can therefore produce 5-minute cache writes that your own `cache_control` settings never asked for.

Those writes show up as `ephemeral_5m_input_tokens` inside the `cache_creation` object of the response's `usage`. Since `cache_creation_input_tokens` is the sum of the values in that object, the automatic writes raise that total too. Account for them when you compare reported cache writes with the breakpoints you set yourself.